The primary thread has stopped, the other threads have stopped too, and the advisor thread ended with no guidance ever delivered. In Claude Managed Agents (beta), that outcome follows from interrupting the whole session while the agent was consulting its advisor, the model it asks for mid-turn guidance. The consultation gets no chance to finish first. The event responsible is a session-level `user.interrupt`, as opposed to one that carries the advisor thread's `session_thread_id`.